**Worked example: confirming a custom SPIFFE ID with py-spiffe**

A Python service calls the Claude API through Workload Identity Federation. It uses a token provider, a function that fetches its JWT-SVID (a short-lived JWT carrying a SPIFFE ID) from the Idira Secure Workload Access (SWA) Agent, so there is no token file to read. Its SWA setup uses a custom SPIFFE ID template. The team created the federation rule with the ID they expect the template to produce, and now they confirm it by checking the claims.

Inside the application container, they set the Kubernetes socket address and fetch a token with py-spiffe:

```bash
export SPIFFE_ENDPOINT_SOCKET="unix:///tmp/swa-agent/public/api.sock"
python3 - <<'PY'
import base64, json
from spiffe import JwtSource

with JwtSource() as source:
    svid = source.fetch_svid(audience={"https://api.anthropic.com"})
payload = svid.token.split(".")[1]
claims = json.loads(base64.urlsafe_b64decode(payload + "=" * (-len(payload) % 4)))
print("iss:", claims["iss"])
print("sub:", claims["sub"])
print("aud:", claims["aud"])
print("lifetime (seconds):", claims["exp"] - claims["iat"])
PY
```

The script takes the middle segment of the JWT, restores its `=` padding, and base64url-decodes it. An earlier attempt from a debug container produced no token, because SWA issues none to a debug container or host shell that the node group's policy doesn't match.

The printed `sub` differs from the team's prediction, which explains their `match_subject_prefix` failure. Since that `sub` is the workload's own SPIFFE ID, they update the rule's `subject_prefix` to match it. Had Python been unavailable in the container, a test call would have shown the claims on the Claude Console's **Authentication events** tab.